An event-planning app shows staff a queue of agent actions with Approve and Reject buttons. The developer must decide which identifier each button sends back, and whether "approve all" needs a loop of requests.

In Claude Managed Agents, a tool call paused by the `always_ask` permission policy, or paused under `auto` (server evaluation of each call), is answered with a `user.tool_confirmation` event. Its `tool_use_id` is the event ID, beginning `sevt_`, of the triggering `agent.tool_use`, `agent.mcp_tool_use` or `agent.custom_tool_use` event. A `toolu_` ID is the wrong value. Several confirmations can travel in one `events` request, so no loop is needed:

```json
{ "type": "user.tool_confirmation", "tool_use_id": "sevt_abc123", "result": "allow" }
{ "type": "user.tool_confirmation", "tool_use_id": "sevt_def456", "result": "deny", "deny_message": "Read .env.example instead" }
```

The optional `deny_message` reaches the agent as the rejected tool result. Confirming an event whose `evaluated_permission` is not `"ask"` returns a 400.